When should the additional upgrade work for an unusual setup be done, and in which files? For self-hosted Claude Managed Agents, do it before the old release stops running, and put any setting changes into the files that belong to the new release, leaving the old release's files alone. This is the default for all upgrade special cases, and it holds unless the instructions for a specific case give a different order or target.